An unauthenticated connection is what this Python call produces:

```python
streamable_http_client(MCP_SERVER_URL)
```

If the Model Context Protocol (MCP) server behind your Claude Managed Agents (beta) custom tools requires a login, configure an `http_client` and hand it to the MCP transport. PHP and Ruby do the equivalent with `headers`, Rust with `.custom_headers()`, Java with `.customizeRequest()`, and C# with `AdditionalHeaders`. Go supplies an `HTTPClient`, and TypeScript sets `requestInit`.